A single recommendation from Claude among several options keeps its assumptions out of view. A scientist who asks "Of the experiments we brainstormed, which is the best to start with?" receives the most likely answer, much as a request for a random number between 1 and 10 often brings back 7. Claude Academy's beta course AI Fluency for Scientists makes this comparison in its lesson on getting answers that can be validated.